**Decision guide: a customer STEP file in Claude for Manufacturing**

The `rfq-to-quote` skill in the Claude for Manufacturing plugin handles a customer's STEP file on path C1 of its design step. The path is unverified and has never been run through the Fusion connector. These questions decide what happens to the file.

**Is Fusion connected, and is the file on that machine?** The plugin works only with the Fusion desktop app, never the web client, and it has no server-side fetch path. The STEP file has to be on the machine running Fusion. When it is, the file is imported as bodies into a new document.

**Did the import fail, or is Fusion not connected?** The skill then either reads the STEP file as text without CAD, labelled unverified, or takes a hand-entered feature list.

**Should the imported geometry be modified?** No. Path C1 adds no sketch, performs no extrude and leaves the bodies unchanged. It only reads the bounding box, the volume, and the planar and cylindrical faces with their sizes.

**Can a recognised hole or pocket be accepted as it stands?** Not without confirmation. A STEP file holds bodies and has no feature history, so holes and pockets are inferred from faces. Each one is a reading that must be confirmed at the checkpoint called Gate 3.

**Where does a tolerance come from?** This path reads none from the STEP file. A tolerance is taken from a drawing or from the customer's text, and otherwise it is placed on the `unreadables` list.